**Surely there's a new flag for deterministic-ish output?**

We have a ticket classifier on Claude Sonnet 4.6 with `temperature` turned down so labels stay steady. I assume Claude API version `2026-10-21` moved that control somewhere else. Where did it go?

**Answer:** It didn't move anywhere; no other setting replaces it. Claude Sonnet 4.6 is one of the models that accept non-default sampling values, and on `2026-10-21` a request that lowered `temperature` for more consistent output loses that effect. Sending the parameter on that version returns a 400 error. You have two choices for a request that depends on a non-default value. Stop sending the parameter, and the request samples at the default `temperature` of 1.0. Or keep that particular request on API version `2023-06-01`, where your lowered value still applies.